**Q: Several of our claude.ai projects bill to the same code. If I group by the tag alone, do I still have to add them up myself?**

No, the report combines them. When a Usage and Cost Analytics API report (beta, Claude Enterprise) is grouped only by a project tag, such as `tags.claude_project[cost_code]`, projects that share a value fall into one row.

Take a month with four pieces of spend: $864 and $300 from two projects tagged `CC-4410`, $150 from a project with no `cost_code` value, and $500 of usage outside any project. Grouped by `cost_code` alone, the report has two rows. `CC-4410` shows $1,164 USD, and `null` shows $650 USD. Note that the `null` row mixes untagged projects with usage that has no project at all.